A bank-branch fit-out contractor runs a Claude Console (Claude Platform) organization for its estimating app and a Claude Enterprise (claude.ai) organization for office staff. One developer has two chores covering both: maintain the list of permitted network addresses, and produce a monthly figure for consumption and spend. He fears writing everything twice.

Both chores rest on features that the two organization types share. The Admin API's IP allowlist endpoints are available to each, in beta on both sides. Usage and cost reports come from the Usage and Cost Analytics API, which likewise serves Console and Enterprise organizations.

The office account has one more option: Claude Enterprise organizations can also get usage and cost reports from the Claude Enterprise Analytics API. For a report that spans both accounts, the Usage and Cost Analytics API is the common route. His Admin API calls still need a different key for each organization type.